**I pay for Claude already. Does that cover the service a plugin's connector talks to?**

Not necessarily. A Claude plugin can bundle MCP connectors, which give Claude access to an external tool or data source. The service on the other end of a connector is run by that service's provider, and the provider may require you to have its own account or a paid plan.

To see which services are involved, open the plugin from your plugins list at claude.ai/customize/plugins/yours and look under **Connectors**. Then check with each provider about what account or plan it requires.